**Estimating a research agent's spend beyond tokens**

Consider a Claude Managed Agents (beta) session that performs 200 web searches over five hours of running time. Searches are priced at $10 USD per 1,000, which comes to $2, and running time at $0.08 USD per hour adds $0.40. Token charges come on top, each priced at the serving model's list price. The sum of all three is the session's list cost, the figure checked against its budget.